**What makes an eval for a Claude application trustworthy**

An eval for a Claude-powered application has three parts: a set of input examples, a runner that executes the app against each input, and a method for grading each output. Developers typically build one before a change such as a model migration, a prompt rewrite or a new tool, so that they can tell whether the change helped.

Two approvals are needed before the results carry weight. The person who will rely on the eval has to sign off on the inputs and, separately, on the grading method. Forty plausible-looking cases and a sensible-looking rubric are easy to generate, but if that person never reviews them, nobody trusts the scores that come out.

The grading approval deserves particular care when the grader is itself a language model, known as an LLM grader or model judge. Such graders are convenient and usually reasonable. They can also be gamed, and they can fixate on surface features of an answer. For that reason a person should read graded examples before the rubric, meaning the criteria the judge applies, is locked in. Where a programmatic check exists, one written as ordinary code, it is the better choice and should be used ahead of a model judge.

Scope also affects what gets approved. A flow is one distinct job the application performs, and each flow gets its own eval. An application with six flows needs six evals, and the one to build is the one that was asked for. A single grand unified eval covering everything is a known failure mode.